A product marketer at a maker of hiking boots gets a question from his director: when shoppers ask the popular AI assistants about the company, what do they hear? He does not want to open each assistant separately, and he needs to know which ones a single tool would cover.

AI Search Visibility by Markifact, a plugin in the Claude marketplace, addresses this. According to Markifact's listing, its AI Search Visibility MCP checks how five services answer about a user's brand: ChatGPT, Gemini, Perplexity, Claude and Google AI Mode. Claude is therefore both the place where the marketer uses the plugin and one of the assistants whose answers are checked. The five names come from Markifact's own description, so he can present them to his director as the vendor's stated coverage.